**`BetaSkill` and `BetaSkillVersion` properties in Anthropic C# SDK 12.44.0**

`BetaSkill`, the Skill object of the beta Skills service in the Anthropic C# SDK, took on two new property names in version 12.44.0 (2026-08-27):

```text
DisplayTitle  -> DisplayName   (also on SkillCreateParams)
LatestVersion -> LatestVersionID
```

`BetaSkillVersion`, the type for a single version of a Skill, became addressed by its `ID`, a value of the form `skver_…`. Its former `Version` property, which held a Unix timestamp, was removed.